# Questions and Answers: How the claude-for-legal Cookbooks Fit Together

**Are the managed agents separate from the plugins?**
They are the same agents with the same skills. In Anthropic's repository anthropics/claude-for-legal, each agent is available as a Claude Code plugin in a vertical directory at the repo root, and as a Claude Managed Agent template that a platform team runs behind its own workflow engine. Each directory under `managed-agent-cookbooks` is a deploy manifest referencing the matching plugin's canonical system prompt and skills, which keeps one source of truth.

**How does a manifest reference a plugin?**
The `agent.yaml` files use the real `POST /v1/agents` field names along with a few conveniences. These two point at the plugin's directory:

```
system: {file: ../../<plugin>/agents/<agent>.md, append: "..."}
skills: [{from_plugin: ../../<plugin>}]
```

The deploy script turns the first into `system: "<inlined contents + append>"`. For the second, it uploads every `skills/*` under the plugin directory and produces `[{type: custom, skill_id: ...}, ...]`.

**What other forms are accepted?**
A literal prompt written as `system: {text: "..."}` resolves to `system: "<text>"`. A skill given as `skills: [{path: ../../...}]` resolves to `skills: [{type: custom, skill_id: <uploaded-id>}]`.

**Can one named agent invoke another?**
Direct calls between named agents never happen. An agent that needs another places a `handoff_request` in its output. The repository's example is `launch-radar` surfacing a launch that needs a full review memo.

**What carries the request onward?**
Either `scripts/orchestrate.py` or the team's own event bus routes it to the target session as a new steering event, meaning a fresh instruction for that session. The reference script hard-allowlists its targets and validates payloads against a schema.